The REST API preflight runbook in the partner-built Zoom plugin (Anthropic's knowledge-work-plugins repository) works through six checks in a fixed order. It first confirms the auth flow and endpoint, then scope and account context, then ID semantics, then pagination and rate limits, then webhook-driven workflows, and finally runs quick probes against the API. After these six steps it offers a fast decision tree that maps error symptoms to likely causes, and it ends with a list of common integration mixups.